`/code-modernization:modernize` is the front-door command that version 1.0.0 of the code-modernization plugin for Claude Code introduced. It asks once what you want done with your code and records the answer in `analysis/<system>/INTENT.md`. It then shows the road ahead and gives the exact first command to run. Its `--source <path>` option links the code so that nothing has to be copied.

```
/code-modernization:modernize --source <path>
```